Getting agents onto the web from a self-hosted Claude Managed Agents server starts with two confirmations: that the inference provider supports the web tools required, and, when there is a model gateway, that its owner vouches for both tool definitions passing through unchanged. Expect session text to be exposed afterward, through queries sent to the provider's search service and URLs sent to sites. The remaining work is one settings file edit, which must then be applied, making `web_tools.enabled` true:

```yaml
web_tools:
  enabled: true
```